**`sessions.create()` and the two steps that follow it (Claude Managed Agents)**

`sessions.create()` is the first of three runtime steps for a Claude Managed Agents session, one run of a hosted agent:

1. Create the session.
2. Open the session's event stream.
3. Send the kickoff event, either `user.define_outcome` or `user.message`, never both.

Steps 2 and 3 must not be swapped. The stream has to be open already at the moment the kickoff is sent.